**Standing rules and dated rules in the daily-brief preferences**

The example preferences file of the daily-brief quickstart, a scheduled Slack-briefing agent in Anthropic's `claude-quickstarts` repository, holds two kinds of instruction. Most carry no end date. One heading, Temporary rules, is for instructions that have one.

**Standing rules on delivery.** Destination names a single Slack channel for the post, `C0345678912` (#example-brief) in the template, and tells the agent not to read that channel as a source. It asks for one post each weekday, with the title "Daily brief, <weekday> <month> <day>".

**Standing rules on form.** Length caps the brief at 8 lines and adds, "A count is never an item." Mentions tells the agent to mention no one and to write people's names as plain text.

**Standing rules on omission.** Exclusions names three things to skip: messages from bots, pull requests from dependabot, and anything in a thread to which the reader has already replied.

**Dated rules.** A temporary rule is written as `until <date>: <rule>`, and the agent drops it after that date. The template ships with none and documents the format in place:

```markdown
## Temporary rules

- None. (Format: `until 2026-10-01: <rule>`. The agent drops a rule after its date.)
```

The difference lies in how each kind ends. The 8-line limit, the title pattern and the exclusions have no date attached and stay as written in the file until the user edits them. A rule beginning `until 2026-10-01:` stops applying after 2026-10-01 because the agent drops it.